Whether to wait for a late supplier is the buyer's call, as is the sourcing decision itself. The bids already received can be compared before all are in, provided the gap is stated on the comparison: for example, that 2 of 3 bids arrived, which supplier has not answered, and how many days past the due date that supplier is. This condition governs the bid comparison in the Claude for Manufacturing plugin's supplier-quote-request skill.